Before choosing a model for an agent that will act with an end user's stored third-party credentials, compare its ID with this list: `claude-haiku-4-5-20251001`, `claude-haiku-5-5`, `claude-sonnet-4-6`, `claude-sonnet-5`, `claude-sonnet-5-5`, `claude-sonnet-5-6`, `claude-opus-4-5-20251101`, `claude-opus-4-6`, `claude-opus-4-7`, `claude-opus-4-8`, `claude-opus-5`, `claude-opus-5-5`, `claude-opus-5-6`, `claude-mythos-preview`, `claude-mythos-5`, `claude-mythos-5-1`, `claude-mythos-5-2`, `claude-fable-5`, `claude-fable-5-1` and `claude-fable-5-2`. These are the models supported by the vaults feature of Claude Managed Agents, which is in beta under the header `managed-agents-2026-04-01`.